**`created_by` on a Plugins API plugin**

`created_by` records who created a plugin in the Claude Enterprise Plugins API. A person working in claude.ai appears as a `user_actor`, whose `email_address` might be `null`:

```json
{"type": "user_actor", "user_id": "user_...", "email_address": "..."}
```

An API key appears as an `api_actor`:

```json
{"type": "api_actor", "api_key_id": "apikey_..."}
```

These two are not a closed set, since other actor types might appear. The whole field is `null` when no creator is recorded, as with plugins synchronized from Git.